Getting an agent running quickly and writing little code both point to the same first step with the browser and computer toolsets (beta) in Anthropic's Python and TypeScript SDKs: check whether a provider already publishes a driver, the component that operates the browser or desktop. If one fits, the agent takes a few lines. Only when none does should you move to the advanced route, a custom driver built on a browser automation library such as Playwright.